`batch.ID` and `batch.ProcessingStatus` are the fields to read after `client.Messages.Batches.New` returns in the Anthropic Go SDK. The call submits requests to Claude's Message Batches API and hands back a batch object, which does not contain the model's answers. `batch.ProcessingStatus` reports the state of the batch, and `batch.ID` is the value that later `Get` and `ResultsStreaming` calls take.

```go
batch, err := client.Messages.Batches.New(ctx, anthropic.MessageBatchNewParams{
    Requests: requests, // []anthropic.MessageBatchNewParamsRequest
})
if err != nil {
    log.Fatal(err)
}
fmt.Println(batch.ID, batch.ProcessingStatus)
```